Before his team adopts any new add-on for Claude, an engineering manager called Dmitri writes a short internal note recording exactly which tools it brings. A developer has asked for one that searches both the web and coding documentation, so Dmitri needs the precise tool names.

The add-on in question is Exa, a connector in the Claude marketplace described as "Web Search + Code Docs Search." Under the heading "Tools," its listing shows two entries:

```
web_search_exa
get_code_context_exa
```

Dmitri copies both identifiers into his note as written. For context he adds what the listing says Exa MCP does overall: it runs real-time web searches, extracts content from any URL, and finds code examples and documentation by searching GitHub repos, docs sites and StackOverflow. He found all of this at https://claude.com/marketplace/plugins/exa-connector, the page that also carries the "Add to Claude" link.